Three hours into planning a kitchen renovation with Claude, Devon worries that the cabinet measurements he gave at the start are gone. The chat has grown long, and Claude has condensed the early part of it. Devon has code execution enabled, so what happened is automatic context management: as a conversation nears the limit of the context window (the amount of information Claude can handle in one chat), Claude summarizes earlier messages to keep going. Summarizing does not throw the history away. The full chat history is preserved, and Claude can still reference it afterward. Devon doesn't need to retype his numbers into a separate notes file just to keep them available; he can ask Claude about the measurements from the beginning of the conversation.